During a cleanup, an administrator named Rosa finds an old encryption key record in her Claude organization. The only Workspace that used it was archived last year, so she assumes the record is unused and can be removed.

The `attachment` field of the Claude API's `ExternalKey` object, the CMEK config created by `POST /v1/organizations/external_keys`, answers the question. Its `type` is `"attached"` or `"unattached"`, and it reports whether any workspace uses the config to encrypt its data. Live and archived workspaces both count, because an archived workspace's data remains encrypted under the config. Deleted workspaces don't count. Rosa's record therefore shows:

```json
{
  "attachment": {
    "type": "attached"
  }
}
```

Only an attached config is used by the encryption path. A config whose attachment is `unattached` is inert and can be deleted, so those are the ones to pick for cleanup.